**Two of our self-hosted Claude Managed Agents servers listen on different addresses, and each admin swears they didn't change anything. Where's the evidence?**

Compare their startup logs. When a self-hosted Claude Managed Agents server boots, it logs every setting that you set, plus most of the defaults, and it tags each one with the origin of its value. A line like this says that the address came from the YAML settings file:

```text
server.addr=0.0.0.0:8400 (file)
```

Find the `server.addr` line on both servers and read the tag. An environment variable overrides the file and the file overrides the default, so a different origin would explain the mismatch.

Two limits apply. Some defaults aren't listed, and a secret is printed as `***`, so the log won't let you compare secret values between the servers.